**The 365-day environment key for your own workers**

After 365 days, the environment key for workers you run against a self-hosted Claude Managed Agents server no longer works, so plan its replacement ahead of that date. You see the key a single time, as the `sk-ant-oat01-...` value of `ANTHROPIC_ENVIRONMENT_KEY`. Save it in a secret manager along with its `etok_...` ID and its expiry. The same output includes export lines for `ANTHROPIC_BASE_URL` and `ANTHROPIC_ENVIRONMENT_ID` (an `env_...` value), plus a worker start command. All of it comes from running the admin CLI's `cma-server-admin bootstrap`.